**`thread_not_found`: the lone 404**

`thread_not_found` is the only message thread error code returned with HTTP status 404; the other four come with 400. It means that the Claude Messages API can't continue the stored conversation, and the response doesn't give the reason. Message threads are in beta (header `message-threads-2026-08-12`) and are best-effort, so a client keeps its own copy of the history. The remedy, called a replay, is a new request with that full conversation and this field:

```json
"thread": {"type": "create"}
```